**Can a firewall rule for Anthropic go stale without warning?**

Some calls on Claude Platform on AWS and on some other clouds and regions originate from unlisted addresses that are subject to change, so a rule built from such an address may stop matching. A rule built from the listed addresses is steadier, because notice comes before any change to them. Those listed addresses are Anthropic's fixed inbound and outbound IP addresses, used for connections to and from Anthropic respectively.